**One header constant for two styles of fallback config**

*Our codebase sends `fallbacks` to the Claude API as a list of models in some services and as the string "default" in others. Can a single beta value cover both?*

Yes, use the July one:

```
anthropic-beta: server-side-fallback-2026-07-01
```

It works with the array of model objects, such as `"fallbacks": [{"model": "claude-opus-4-8"}]`, and with the scalar `"fallbacks": "default"`. The earlier value, `server-side-fallback-2026-06-01`, is valid for the array form alone, so your "default" services cannot share it. Those are the only two accepted values for the server-side refusal fallback beta, which re-runs a declined request on another model. Any other `server-side-fallback-*` string returns a 400, so copy the date exactly.